**Reading the tool list in the MCP Inspector**

The list of tools in the MCP Inspector, a testing tool for MCP servers, is the same list Claude chooses from once the server is connected to Claude Code. Claude decides which tool to call by reading each tool's name and description. Check two things in the list. Every tool you wrote should appear, such as both `find_available_rooms` and `book_room` on a room booking server. Each description should say clearly what its tool does.